Claude's web search tool extends what a supported model, such as Claude Sonnet 5.6 (`claude-sonnet-5-6`), can answer past its knowledge cutoff, the point where its training data ends. The tool retrieves real-time content from the web, and the model builds its reply on that up-to-date information. The response carries citations for sources drawn from the search results, so a reader can see where the material came from. The feature is stable on the Claude API.